An IT administrator who looks after a studio's developer laptops asks what will happen to their Claude Code installs if the update channel they follow gets rolled back to an old release.

For native installs, Claude Code 2.1.353 set a rule that takes effect on January 6, 2027. From that date, when a release channel moves back to a release before 2.1.353, native installs stay on the version that they have instead of following the channel down.

The older release remains available on request. If the administrator does want it on a machine, this command still installs it, with the version number in place of `<version>`:

```bash
claude install <version>
```